**Our headcount changed and we have a new general counsel. I assume I have to go back to the Claude for Legal plugin I set up first to fix the company details?**

That assumption is mistaken. The Company Profile, the file of company facts that all of Anthropic's Claude for Legal plugins share, is first written by whichever plugin you set up first, but updates are not tied to that plugin. There are two ways to change it. You can open the file and edit it directly, or you can re-run this command from any Claude for Legal plugin:

```
/cold-start-interview
```

Both routes update the same shared profile, which the other plugins read.